**Q: Adding a skill to Claude for Manufacturing. I copy the CSS and component snippets into its SKILL.md so it's self-contained, yes?**

No. The Claude for Manufacturing artifact style keeps all CSS and component detail in `shared/artifact-style.md` so that the style rules do not make the skills' SKILL.md files grow. A skill's delivery step is one line: "Render the report using the house artifact style." That line links to `shared/artifact-style.md` with a path relative to the skill's own folder, and it names the components the skill uses. Components defined in the shared file include the header, freshness banner, stat tile, status pill, table, proposal block and footer.